A new hire just received a fresh laptop, installed the Claude Desktop app, and signed in. She wants the app to track her pull request's test results and repair failures the way her teammate's does. The IT checklist she followed covered her editor but nothing from GitHub.

Pull request monitoring in the Code tab depends on the GitHub CLI, the command-line tool called `gh`. It has to be installed on her machine, and it also has to be authenticated. Installing it without logging in isn't enough.

She installs it from https://cli.github.com/ and authenticates it. With that requirement met, a pull request she opens appears in the **Changes** card of the session details panel with its CI status, and its **⋯** menu offers **Auto-fix** and **Merge when ready**.